Chloe is learning to program and uses Claude Code for her coursework. Scrolling back through a conversation, she notices that some lines begin with a small symbol of four dots, and she wonders whether Claude wrote them.

The symbol is the ∷ mark. Claude Code 2.1.337 changed most warnings, errors and notices in the conversation to start with it, so that they are easier to tell apart from Claude's replies. When Chloe sees ∷ at the start of a line, she is reading a warning, an error or a notice and not part of Claude's answer.

The change covers most of these messages, not all of them. A line without the ∷ mark can therefore still be a warning, error or notice.